A bike-share company's dispatchers approve agent actions from their phones, so an answer can take a while to arrive. The TypeScript developer needs an approval function that waits, and needs to know what data it is handed.

In the beta computer toolset of the Claude TypeScript SDK, that function is `confirm`, and it can be async. It takes a `BetaComputerConfirmContext`, where `ctx.member` names the tool and `ctx.input` holds its input, and it yields a boolean. It goes to the constructor of the driver, the class operating the desktop.

```typescript
import type { BetaComputerConfirmContext } from "@anthropic-ai/sdk/helpers/beta/toolsets";

// askUser, MyDesktop, and display are the developer's own.
async function confirm(ctx: BetaComputerConfirmContext): Promise<boolean> {
  return askUser(`Allow "${ctx.member}"?\n${JSON.stringify(ctx.input)}`);
}

const desktop = new MyDesktop(display, { confirm });
```

Python imports the same context type from `anthropic.tools.computer`, reads `context.member` and `context.input`, returns `bool`, and constructs with `MyDesktop(display, confirm=confirm)`.